On launch morning at an architecture firm, employees who try to sign in to Claude with their Microsoft account hit error code `AADSTS65001`. The firm's tenant does not let users consent to apps themselves.

With Claude Desktop on 3P (third-party) and Microsoft Foundry, sign-in fails with this error in tenants that disable user consent, until consent is granted. The administrator checks the Entra ID app registration:

1. Under **API permissions**, select **Add a permission** and find **Azure Cognitive Services** in the API picker.
2. Add the **Delegated** permission **user_impersonation**.
3. Select **Grant admin consent**.

The permission is needed so that the Microsoft Foundry resource accepts the issued token, and the app requests it as the scope `https://cognitiveservices.azure.com/.default`. All three sign-in flows (device code, browser, and broker) need it.